**Archive vs. delete for an agent that has deployments: same cleanup either way, right?**

They differ. In Claude Managed Agents, archiving an agent archives its deployment, and the `deployment.archived` webhook (beta) fires as a result.

Deleting the agent has two possible outcomes. A deployment that runs on a schedule gets archived at its next scheduled run, so the change and its webhook come later than the deletion. A deployment without a schedule is not archived automatically, which means deleting the agent won't bring a `deployment.archived` event for it. Archiving a deployment directly also emits `deployment.archived`.